The employment-legal plugin, part of Anthropic's claude-for-legal GitHub repository, can work with three kinds of outside systems: an HRIS, meaning a human resources information system (Workday, BambooHR, Rippling, ADP); document storage (Google Drive, SharePoint, Box); and Slack. None of these connections is mandatory. The plugin's core features run with file access alone, and a feature whose connector is missing falls back to a manual process rather than failing silently. Leave tracking, for example, uses a local register when no HRIS is present.